A marketplace for music lessons needs an admin screen that can add a per-student record on the Claude side, open one by its identifier, and show all of them in a table. The TypeScript developer assumes such a feature would be in beta and spends a while looking in the wrong part of the client.

The feature is user profiles, and in the Claude API TypeScript SDK it is non-beta. Its namespace hangs directly off the client as `client.userProfiles`, with a method for each of the screen's three jobs:

- `client.userProfiles.create(...)` makes a new profile.
- `client.userProfiles.retrieve(id)` fetches one profile by its id.
- `client.userProfiles.list()` lists the profiles.

The id that comes back has a further use outside the admin screen. When a student chats with the practice assistant, the backend passes it as `user_profile_id` on `client.messages.create`.